`url_sources` is an optional object on the `web_fetch_20250910` tool in the Claude Messages API. It decides which sources contribute to the set of URLs that the web fetch tool may fetch. Its fields are `client_tool_results`, `server_tool_results` and `user_input`. Omitting `url_sources` means that every source contributes. In this entry, results from client tools add no fetchable URLs:

```json
{
  "type": "web_fetch_20250910",
  "name": "web_fetch",
  "url_sources": {
    "client_tool_results": {"type": "none"}
  }
}
```